**Decision guide: does the Brex integration for Claude cover a given question?**

Brex is offered in the Claude marketplace as "Intelligent finance automation", a connection between Brex and Claude for automating a company's finances. A quick way to judge whether it fits a need is to match the subject of a question against the names of the tools that the integration lists.

**If the question concerns a card,** two tools name that subject: `get_card_by_id` and `list_my_cards`.

**If it concerns expenses or limits,** the matching names are `list_my_expenses` and `list_my_limits`.

**If it concerns policy,** the tool is `get_expense_policy`.

**If it concerns when a reimbursement pays out,** the tool is `get_reimbursement_payout_date`.

**If it concerns a person,** four user lookup tools are listed. `get_user_by_id` names an ID as the way in, and `list_users_by_name_or_email` names a name or an email address. The other two are `get_user_myself` and `list_users`.

**If the concern is administrative control,** the Brex listing states that access is permission-based. Its claim is that this ensures admin oversight while streamlining management.

Those six card, expense, limit, policy and reimbursement tools and four user lookup tools make up the full list of ten on the Brex listing.